**Keeping an image near 1,200 tokens on the Claude API**

An image resized to 1280×720 before upload tops out near 1,200 input tokens on the Claude API, which makes that resolution a safe default. Sending images or PDFs at full resolution costs more whether or not the extra pixels help the task. The reason lies in vision tokenization, which counts pixel area: each 28×28 patch is about one token. Pre-downscaling to what the task requires is the lever that lowers this cost. Check Anthropic's Vision documentation to confirm that the formula is still current.